**We're about to roll out Claude Desktop on Amazon Bedrock, and I'm tempted to switch off crash reporting on day one. Any downside?**

The cost is in support. Disabling essential telemetry (crash reports, error stack traces, and performance timings) in Claude Desktop on third-party (3P), by setting `disableEssentialTelemetry` to `true`, opts your organization into a manual support model. Anthropic then receives no crash or error reports from your fleet. When something breaks and you want help, your own team has to collect application logs from the affected machines and send them to Anthropic directly. Anthropic's recommendation is to leave essential telemetry enabled during the initial rollout. The reports never contain prompt or response content.